**Decision guide: automatic or manual pagination for `list()` in the Anthropic Python SDK**

A `list()` call in the Anthropic Python SDK returns results in pages. Listing Message Batches, the asynchronous jobs of the Claude Batches API, is a typical case. There are two ways to move through the pages.

*Choose direct iteration when you want everything.* Looping over the return value fetches page after page automatically, and this holds for every `list()` method in the SDK:

```python
for batch in client.messages.batches.list(limit=20):
    print(batch.id, batch.processing_status)
```

That loop reports all batches. A report on every batch, or a search for one among all of them, belongs here.

*Choose manual control when your code decides whether to continue.* Keep the returned page object and use its members:

| Member | Role |
|---|---|
| `first_page.data` | items on the current page |
| `first_page.last_id` | the cursor |
| `first_page.has_next_page()` | checks for a further page |
| `first_page.get_next_page()` | retrieves the following page |
| `first_page.next_page_info()` | gives information for the next page |

```python
first_page = client.messages.batches.list(limit=20)
for batch in first_page.data:
    print(batch.id, batch.processing_status)
if first_page.has_next_page():
    second_page = first_page.get_next_page()
```

This snippet handles one page and advances only when another exists.

*Avoid mixing the two up.* Reading `.data` is appropriate in the manual approach, where one page at a time is the goal. It is the wrong tool for obtaining the full set, since `.data` never reaches past the current page.